**Opening an already-connected session from a script**

Lena maintains a CI job that drives a browser against her team's MCP server. The job clicks through forms to add the server and connect, and those steps are fragile.

The MCP Inspector web client supports deep links, so a script, a CI harness, or the CLI's `--print-handoff` can reach a connected Inspector with a single navigation:

```
http://127.0.0.1:6274/?serverUrl=<url>&transport=http|sse&autoConnect=<token>
```

- `serverUrl` is the MCP server URL, restricted to `http:` or `https:`. A crafted `javascript:` or `file:` value is rejected.
- `transport` is `http` (the default) or `sse`.
- `autoConnect` is a required CSRF gate. It must equal the per-launch session token, which only whatever started the Inspector's Node server knows.

Lena pins a known token with the `MCP_INSPECTOR_API_TOKEN` environment variable and passes the same value as `autoConnect`.